**Can a wait itself be marked as still running?**

When Claude is waiting and nothing has finished, replying with `"status": "running"` might seem natural. That form isn't allowed for this reply. What goes in the next `user` message is an ordinary block:

```json
{ "type": "tool_result", "tool_use_id": "toolu_02", "content": "No news. The wait ended after 120 seconds." }
```

If output from earlier slow calls is ready, add those late results to the same message. This is how an application answers a call to the wait tool when it uses async tools on the Claude API with a model that supports them.